**Q: How do I audit who can get into a Claude Code Security scan project?**

Query the Compliance API's activity list for two types, since access to a scan project changes in two ways. Individual access is tracked by `claude_code_security_scan_project_member_updated`, which is written when a person's access to the project is granted, changed, or revoked. Organization-wide exposure is tracked by `claude_code_security_scan_project_visibility_updated`, which is written when the project is shared with the organization or made private.

```
GET /v1/compliance/activities?activity_types[]=claude_code_security_scan_project_member_updated&activity_types[]=claude_code_security_scan_project_visibility_updated
```

Checking only the member type would miss the moment a project was shared with the whole organization. Keep paging until `has_more` is `false`, because a page can hold fewer than `limit` activities while more remain.